**`ui.domain` for MCP Apps in Claude**

`ui.domain` is a setting for an MCP App, the interactive UI that an MCP server supplies and that a host renders in a sandboxed frame. Setting it for Claude lets conversations share one sandbox origin. A shared origin is required when the UI runs its own OAuth flow, so a developer building that kind of flow into the interface should set `ui.domain`.